While smoke-testing a smart-speaker skill, a developer set the output limit very low and forgot about it. The speaker now reads a few words and falls silent. The Claude Messages API returned a successful response, so no error was raised. The clue is `stop_reason`, the field that explains why generation ended: it equals `"max_tokens"` when the reply reached the request's limit. Ten tokens cannot hold an answer to a broad prompt, as this Python SDK call shows:

```python
client = anthropic.Anthropic()
response = client.messages.create(
    model="claude-opus-5-6",
    max_tokens=10,
    messages=[{"role": "user", "content": "Explain quantum physics"}],
)

if response.stop_reason == "max_tokens":
    print("Response was cut off at token limit")
```

On that branch, consider sending another request to continue the response, or raise `max_tokens`. If the request enables Resumable Messages (beta), use that feature's steps instead.